A utility company's transformation lead has approval to form a permanent AI team. Her first draft of the roster is all engineers from one department, and she wonders who is missing.

Anthropic's Enterprise AI Transformation Guide calls such teams centers of excellence, meaning specialized groups that sustain and expand AI capabilities. Step 3, "Scale impact," advises structuring them with clear accountability and with cross-functional representation that prevents siloed thinking.

The guide names three roles to include. Technical architects understand system integration and data flows. Domain experts from each major function translate business needs into AI opportunities. Data scientists optimize model performance and identify emerging capabilities.

Checked against that list, her roster needs experts from each major function, coverage of the architect and data scientist roles, and a clear statement of who is accountable.